**Q: For a diagram of our Claude Managed Agents setup with a self-hosted sandbox, what goes on our side of the line and what goes on Anthropic's?**

Two things belong on your side: tool execution and the sandbox filesystem. A self-hosted sandbox keeps both on infrastructure that you control.

Attached memory stores belong on Anthropic's side. Their contents remain stored by Anthropic even when the sandbox is yours, and they are copied to your sandbox for the session. Draw an arrow from the memory store into your sandbox rather than placing the store inside it.

Where model requests are served is a different setting again. That is the inference geo, which comes from the agent's `inference_geo` pin, a session override, or the workspace default.